**What browser use adds beyond screenshots and clicks**

Browser use, identified as `browser_toolset_20260801`, is a client toolset: the developer's application hosts the browser being driven. Anthropic launched it on August 19, 2026. Its scope is a browser viewport, not a whole desktop, and it reads the page itself, including the accessibility tree, elements, forms, and tabs. On top of screenshot-and-click control it offers element references, form input, tab management, download reporting, and file upload, which is opt-in.